Final reports from Claude Fable 5.2 have to be understandable without outside context. Early testers judged the model's writing better than Claude Fable 5.1's and about as clear as Claude Opus 5.5's. That rating does not remove a practical gap: after a long agentic task, the person reading the report has usually not seen the tool calls that ran or the files that were opened, so the report must carry its own meaning.